**Fixing cut-off words in equal-length chunks**

Words broken mid-sentence and missing context are the typical problems when documents are divided into pieces of about equal length, a method known as size-based chunking. The remedy in a Retrieval Augmented Generation (RAG) pipeline for Claude on Google Cloud's Vertex AI is to let every piece repeat some characters from the pieces next to it, so boundaries are less abrupt and more context survives. This technique is called overlap between chunks.